**Q: We run on Claude Platform on AWS. Do I just reuse the `api.anthropic.com` command with a bearer API key to remove a workspace from a telemetry destination?**

Claude Platform on AWS has its own form of the call. It goes to a regional `aws-external-anthropic` host and is signed with AWS Signature Version 4 (SigV4) using your AWS credentials:

```bash
curl https://aws-external-anthropic.$AWS_REGION.api.aws/v1/organizations/telemetry_destinations/$DESTINATION_ID/workspaces/$WORKSPACE_ID \
    -X DELETE \
    -H 'anthropic-version: 2026-10-21' \
    --aws-sigv4 "aws:amz:$AWS_REGION:aws-external-anthropic" \
    --user "$AWS_ACCESS_KEY_ID:$AWS_SECRET_ACCESS_KEY" \
    -H "x-amz-security-token: $AWS_SESSION_TOKEN" \
    -H "anthropic-workspace-id: $ANTHROPIC_AWS_WORKSPACE_ID"
```

Two workspace variables appear here. `$WORKSPACE_ID` in the path is the workspace being removed from the list (`wrkspc_...`), and `$ANTHROPIC_AWS_WORKSPACE_ID` fills the `anthropic-workspace-id` header. `$DESTINATION_ID` is the destination's `tdst_...` ID.